A sports-league fixture generator sometimes hands back half an answer: Claude says it will ask for a second opinion, and then the response ends.

With the advisor tool (beta, Claude Messages API), an executor model consults an advisor model server-side. A response may stop with `stop_reason: "pause_turn"` before that call runs, leaving a `server_tool_use` block with no matching `advisor_tool_result`. Resuming takes no user message and no `tool_result`. Append the assistant content untouched and resend with the same tool and header. A resumed turn may pause again, so this Python SDK code loops:

```python
tools = [{"type": "advisor_20260301", "name": "advisor", "model": "claude-opus-5-6"}]
while True:
    response = client.beta.messages.create(
        model="claude-sonnet-5",
        max_tokens=16000,
        betas=["advisor-tool-2026-03-01"],
        tools=tools,
        messages=messages,
    )
    messages.append({"role": "assistant", "content": response.content})
    if response.stop_reason != "pause_turn":
        break
```

The API runs the pending call and continues the turn. Requests that enable Resumable Messages (beta) continue with a resumption token instead.